# Remote Control in an app-hosted Claude Code session

Remote Control, the live connection Claude Code runs for a session, depends on the host app's login when the Claude desktop app or an IDE hosts that session. Claude Code takes its login token from the app rather than from `/login`. After claude.ai rejects the token, Claude Code requests a new one from the app. An answer that the app is signed out, or signed in to a different Claude account, makes Claude Code end the Remote Control session. The local session keeps running without Remote Control.